**Making a lesson from a Claude Tag thread stick**

Suppose Claude finds a useful Datadog query pattern during a channel conversation and the team wants the Datadog skill to include it. Waiting won't produce that change, because Claude Tag leaves the skills repository alone until it is prompted. Someone in the channel can send a message such as this one:

```text
@Claude that worked. Open a PR to the skills repo so the Datadog skill includes that query pattern.
```

What results is a proposed skill update, delivered as a pull request.